An overnight terminal session translates a board-game publisher's rulebooks by calling Claude with the `ant` CLI in a loop. The localization engineer wrote an Okta token to a file at six in the evening and wonders whether picking up a newer token means restarting the shell.

No restart is needed. The session authenticates with Workload Identity Federation, where an Okta-issued JWT is exchanged with Anthropic for a short-lived access token. The `ant` CLI finds that JWT in the file named by the environment variable `ANTHROPIC_IDENTITY_TOKEN_FILE`, and it rereads the file on each exchange.

Whatever the file holds at that moment is what gets exchanged, so a long-running shell needs the file refreshed on a timer. A scheduled job should request a new token from Okta's `/v1/token` endpoint and overwrite the same file with it.